# Code review: names in an npm MCP server bound for the MCP Registry

A pull request prepares a TypeScript Model Context Protocol (MCP) server, packaged on npm, for the MCP Registry (in preview; breaking changes or data resets may occur before general availability). The author's GitHub username is `my-username`, and they log in with `mcp-publisher login github`. Only the relevant properties are shown.

`server.json`:

```json
{ "name": "weather" }
```

`package.json`:

```json
{ "mcpName": "io.github.my-username/weather-server" }
```

**Comment 1, on `name`.** GitHub authentication requires a server name that starts with `io.github.your-username/`. The bare name `weather` lacks that prefix, so publishing fails with "You do not have permission to publish this server". That message signals that the authentication method and the namespace format of the name don't match. Change the value to `io.github.my-username/weather`.

**Comment 2, on `mcpName`.** For npm packages, `mcpName` in `package.json` is the ownership-verification marker, and it must match `name` in `server.json`. After the first fix the two still differ, because one ends in `weather-server` and the other in `weather`. This marker is what to inspect whenever "Registry validation failed for package" appears.

**Requested changes.**

`server.json`:

```json
{ "name": "io.github.my-username/weather" }
```

`package.json`:

```json
{ "mcpName": "io.github.my-username/weather" }
```

The Registry hosts only metadata, so the package goes to npm before the server goes to the Registry. After that, `mcp-publisher publish` sends `server.json` to `https://registry.modelcontextprotocol.io`. A successful run prints "✓ Successfully published" and then a line with the name and version, such as "✓ Server io.github.my-username/weather version 1.0.1".